**Q:** I've always held that scarcity wording belongs on a button only if the scarcity is real. Is Anthropic's marketing plugin on the same page?

**A:** Yes. The `content-creation` skill in the marketing plugin, part of Anthropic's knowledge-work-plugins repository, advises creating urgency in a call to action when the urgency is genuine. Its examples are "Limited spots available" and "Join 500 teams already using this". A separate principle in the same list is to reduce the risk a reader perceives in acting. For that purpose the skill suggests phrases such as "No credit card required", "Cancel anytime" and "Free for 14 days".